**Getting Claude to forget something in an Office app**

Clearing saved conversations does not remove what Claude has noted, and the add-in's settings offer no way to see or erase those notes. A user can ask Claude to forget the item, since Claude is able to delete a note. The Undo button on the notice shown when a note is saved also works: it takes the note away or puts its previous text back. Otherwise a note lasts until the browser profile is wiped. Claude for M365 keeps these memory notes in the `claude-memory` store.